Before migrating a podcast show-notes generator to a newer Claude model, its developer had a grading model score old and new notes separately out of ten, then subtracted the averages. The gap was small, and "good show notes" is hard to pin down, so he doesn't trust it.

Pairwise blind comparison fits this question better. A judge reads the input (the episode transcript) together with two candidate outputs, typically the current system's and a baseline's, and picks the better one. A short rubric is optional.

The method is the natural choice when the question is inherently comparative, as with a model migration or v1 against v2. With fuzzy quality criteria it also tends to be more accurate than scoring each side alone and subtracting, because judges are better at "which of these two is better" than at placing a single output on an absolute scale.